**What does the Pinecone plugin in the Claude marketplace actually do?**

The Pinecone plugin, listed in the Claude plugin marketplace on claude.com, integrates the Pinecone vector database directly into the Claude Code workflow. Its listing describes it as a toolkit with three main uses: managing vector indexes, querying data with natural language, and rapidly prototyping semantic search applications. According to the listing, all of this work can be done without leaving the editor. The plugin delivers these abilities through slash commands such as `/pinecone:quickstart` and `/pinecone:query`, and through access to the Pinecone MCP server, whose tools Claude uses to work with indexes.